The preconfigured dev container for Claude Code is the starting point for standardizing a sandboxed environment across a team. You adopt it by copying it into your repository. A dev container isolates the full development environment, so file tools, MCP servers, and hooks sit inside the boundary along with shell commands. It requires Docker and takes medium setup effort.